The platform engineer behind a travel-booking site's itinerary writer wants access to the Claude API to depend on more than which Okta app is calling. She would like the token to carry an extra label, such as the deployment environment, and have Anthropic check it. Her first idea was a small proxy that inspects tokens.

Workload Identity Federation can do the check in the federation rule, the object that decides which Okta JWTs are exchanged for an Anthropic access token. Custom claims give finer-grained scoping than the Client ID alone, in two steps. First, she adds the claim to the access token in the **Claims** tab of the Okta authorization server. Second, she matches it in the rule's `match` block, either with the `claims` map or with a `condition` written in Common Expression Language (CEL).